Priya runs IT operations at a freight company. One morning she notices that a dispatcher's ask for more Claude usage shows as granted, although nobody on her team remembers approving it.

That can be normal in the Claude Enterprise Admin API, which is in public beta for Enterprise plans with usage credits enabled. A spend limit increase request is what a member submits by clicking "request more usage" in claude.ai. It reaches the `approved` status in three ways. An admin can approve it explicitly, which writes a per-user spend limit at the amount the admin supplies. A different admin action can make usage credits available to the member, such as raising a seat-tier limit or enabling usage credit billing for the organization. Anthropic support can also raise a limit on the organization's behalf. Priya should check for the second and third causes before treating the approval as an error.